Running code and editing files through Anthropic's tools each need a version update if the project jumps from Claude Haiku 3 or Claude Haiku 3.5 to Claude Haiku 5.5. These updates supplement the general migration changes and aren't listed for projects on Claude Haiku 4.5. For code execution, `code_execution_20250522` gives way to the first name below or any later version. For the text editor tool, the second name is the destination.

```text
code_execution_20250825
text_editor_20250728
```